The `ref` field of an output attachment tells the eval hill-climbing report where the artifact's file is. In this claude-api skill workflow for improving a Claude app, each round has a variant directory such as `v2`. The runner writes the output artifact to disk under that directory, for example in `v2/out/`, and sets `ref` to the path relative to the flow root, the directory that contains the variant directories:

```json
{"kind":"html","ref":"v2/out/case_3.html"}
```

This entry goes in the `attachments` list of the trace turn that produced the file.